For a weekly report, the maintainer of a knitting-pattern assistant counts every non-empty cache explanation as a prompt bug. The total mixes two different kinds of result.

Cache diagnostics on the Claude API compares a request with the one given as `diagnostics.previous_message_id`. When the response's `diagnostics` holds a non-null `cache_miss_reason`, its `type` falls in one of two groups. `model_changed`, `system_changed`, `tools_changed` and `messages_changed` identify the first point where the requests diverged. `previous_message_not_found` and `unavailable` mean no comparison was produced. A Python SDK handler can count them separately:

```python
d = response.diagnostics
if d is not None and d.cache_miss_reason is not None:
    kind = d.cache_miss_reason.type
    if kind in ("previous_message_not_found", "unavailable"):
        no_comparison += 1
    else:
        diverged += 1
```

Only the `diverged` counter reflects turns where the API located a change.